`SessionCreateParams` is assembled in two phases in the Anthropic Rust SDK. The builder phase opens with `builder()`, sets `.agent(...)` and `.environment_id(...)`, and closes with `.build()`. The second phase chains extra settings for the Claude Managed Agents (beta) session onto the built value, namely `.async_tools(...)` and `.budget(...)`. In this example `cap` is a `BetaMonetaryAmount` in cents.

```rust
let params = SessionCreateParams::builder()
    .agent(&agent_id)
    .environment_id(&environment_id)
    .build()
    .async_tools(BetaManagedAgentsSessionAsyncToolsParams::enabled())
    .budget(BetaManagedAgentsBudget::limit(cap));
```